Update Claude Code Managed Settings Configuration is the Claude API beta endpoint that changes an organization's configuration for Claude Code managed settings. A request can change the managed settings mode, the RBAC Group order, or both of them. Whichever changes the request makes are applied in one atomic write. The method is POST:

```
POST /v1/organizations/claude_code/managed_settings/configuration
```